**Q: What do I need installed before working on riv2025-long-horizon-coding-agent-demo? I'm on an Apple Silicon Mac, if that matters.**

ONBOARDING.md in anthropics/riv2025-long-horizon-coding-agent-demo, an archived repository that is no longer maintained, lists five development prerequisites:

- The AWS CLI, configured with the `default` profile and with access to your AWS account.
- Docker with `--platform linux/arm64` build support, or Rosetta on Apple Silicon.
- Node.js and npm, which are used for CDK and the infrastructure.
- The `gh` CLI, authenticated to GitHub.
- Python 3.12+.

Your machine matters for the Docker item, which is the one prerequisite where the guide mentions Apple Silicon.